# Decision guide: project settings or credentials in a Zoom Meeting SDK Windows app

Some failures in a Zoom Meeting SDK Windows app are fixed in Visual Studio's project properties, and others in the authentication credentials. The error text shows which kind applies. This guide draws on the Windows reference of the Zoom plugin in Anthropic's knowledge-work-plugins repository.

## If the build fails, look at project settings

*Does the message name `json/json.h`?* "Cannot open include file 'json/json.h'" comes from an unconfigured jsoncpp include path. Make sure that vcpkg installed the library with `.\vcpkg install jsoncpp:x64-windows`, then list `C:\vcpkg\packages\jsoncpp_x64-windows\include` under Additional Include Directories. The alternative is Project Properties → vcpkg → Use vcpkg manifest: Yes.

*Does the message name `InitSDK`?* An unresolved external symbol "InitSDK" appears when `sdk.lib` is not linked. Additional Dependencies needs `sdk.lib`, and Additional Library Directories needs `$(SolutionDir)SDK\$(PlatformTarget)\lib`.

## If the app builds but does not authenticate, read the `AuthResult`

| Result | Meaning |
|---|---|
| `AUTHRET_SUCCESS` | Authentication was successful. |
| `AUTHRET_KEYORSECRETEMPTY` | The key or secret is empty. |
| `AUTHRET_JWTTOKENWRONG` | The JWT token is invalid. |
| `AUTHRET_OVERTIME` | The operation timed out. |

When `SDKAuth` returns `AUTHRET_JWTTOKENWRONG`, three questions narrow down the fault. Was the JWT generated correctly with the SDK Key and Secret? Are its `iat` and `exp` times right? Is the meeting number inside the JWT the same as the meeting number in the join request?